**The operator: one per app, one app per operator**

The operator service account of a Linked billing OAuth app (Claude Platform, beta) is the service account as which your back end calls the Claude API. A service account is a non-human account in your Claude organization. No other account can bill the app's linked customers. Every app needs an operator of its own, so when you choose one, pick a service account that isn't already the operator of a different app.